The financial-analysis plugin in Anthropic's Claude for Financial Services has three skills for working on presentations. deck-refresh re-links and refreshes the charts and tables embedded across a deck. ib-check-deck runs QC (quality control) on presentations, looking for errors and inconsistencies. Neither of those two has a slash command. The third, ppt-template-creator, is triggered with `/ppt-template` and creates reusable PPT template skills.